**Do I have to request client assertions with a different audience for each Claude Platform OAuth endpoint: one for PAR, one for token, one for revoke?**

No, the audience doesn't follow the endpoint. In Claude Platform OAuth (beta), the `aud` claim of the client assertion (the JWT from your identity provider that authenticates your app) comes from your app's settings. Open the app's **Client authentication** tab and copy the **Expected audience** value. Anthropic's example payload uses this:

```json
{ "aud": "https://auth.claude.com" }
```

Use your own app's value rather than assuming it equals the example. The claim holds exactly one audience. The full URL of the endpoint you call, such as `https://auth.claude.com/v1/oauth/par`, is the wrong value, and so is your client ID.